**Fewer tokens, no extras**

A high-volume service on Claude Sonnet 5 may need to spend fewer tokens and be willing to trade away some intelligence for that. Its developers should expect replies that address the request without volunteering further work, because Claude Sonnet 5 adheres strictly to the effort parameter, most of all at its lower levels, and `low` shows the same scoping. The level intended for such cost-sensitive use is `medium`.